Priya runs a travel-booking agent whose notes about customer seating preferences changed overnight. She has the ID of one past entry in a note's history and wants to look at that entry alone, without paging through everything else.

The Claude API beta on Amazon Bedrock has an endpoint for this, Retrieve a Memory Version:

```
GET /anthropic/v1/memory_stores/{memory_store_id}/memory_versions/{memory_version_id}
```

A memory store holds memories, and a memory version is one entry in a memory's history that records a single change and who made it. The endpoint returns exactly one such version. Priya puts her store's ID and the version's ID into the path and sends the GET request to `https://bedrock.$AWS_REGION.amazonaws.com`. The response is the one history entry that she asked for.